**Describing two to five secondary endpoints**

Between two and five secondary endpoints are expected in a generated protocol, and each one is written up separately. The write-up states how the endpoint is measured, at a depth comparable to the primary endpoint, and identifies the validated instrument by name, version and scoring. It then gives timing from the Schedule of Activities (SoA), says who performs the assessment and covers quality control. Claude follows this pattern under the clinical-trial-protocol skill in anthropics/healthcare.